People who hold no administrative role in Claude for Government see only one part of the web portal. As soon as they finish signing in, they are taken to pages that show their own account details, usage limits, and active sessions, and nothing else in the web portal is visible to them. Those pages make up the Account portal. Organization owners are an exception, since sign-in takes them to the organization admin area.